**We moved a workspace to our own bucket and turned off Anthropic Human Review in the same change. Does Anthropic's review stop the moment we save?**

Not immediately. If the switch to customer-owned storage also turns off Anthropic Human Review, that part can take up to 2 hours. Anthropic's review team might still review the workspace's data until then.

This is a longer window than the storage switch itself usually needs. In Enterprise Frontier Safeguards (EFS, in beta), a workspace with no bucket typically starts using your Amazon S3 bucket within 10 minutes, though it can take longer. Both delays are expected even after a successful setup.